# Annotated listing: a Python release agent that halts on a failed step

A release agent shouldn't go on after a build step breaks. This listing uses the Python SDK's tool runner (beta), which runs tools on Claude's behalf, with `claude-opus-5-6`. Here `run_build_step` is a tool defined with `@beta_tool`.

```python
client = anthropic.Anthropic()
runner = client.beta.messages.tool_runner(
    model="claude-opus-5-6",
    max_tokens=1024,
    tools=[run_build_step],
    messages=[{"role": "user", "content": "Build and package the release."}],
)

for message in runner:
    tool_response = None                                    # (1)
    if message.stop_reason == "tool_use":                   # (2)
        tool_response = runner.generate_tool_call_response()

    if tool_response is not None:
        for block in tool_response["content"]:              # (3)
            if block.get("is_error"):                       # (4)
                raise RuntimeError(f"Tool failed: {json.dumps(block['content'])}")

    print(message.content)
```

1. Each iteration starts with no response, so turns without a tool call skip the check.
2. The results are requested only when the stop reason is `tool_use`. `generate_tool_call_response()` returns them before the runner sends them to Claude, which is what makes an early stop or custom error handling possible.
3. The value is a dict of the form `{"role": "user", "content": [...]}`, so the loop walks `content`.
4. Raising ends the loop. Replacing the `raise` with a `logger.error(...)` call records the problem and leaves it for Claude to handle.

The error block holds the exception's type and message. For the stack trace, read your logs: the Python SDK logs the full exception through the standard `logging` module whenever a tool raises an unhandled exception. No other SDK logs a failed tool, so elsewhere you catch and log inside the tool function.

TypeScript offers the same inspection through `runner.generateToolResponse()`. C# exposes no such hook. A C# tool throws `BetaToolError`, and the runner turns it into a `tool_result` with `is_error: true` carrying the content you supplied.